`SSL_CERT_FILE` in `.env` names the certificate file used to trust a private certificate authority in a Docker Compose install of self-hosted Claude Managed Agents, as needed when your authority signed a Model Context Protocol (MCP) host's certificate. If it's already set, add the authority's certificate to the named file. Otherwise, put `ca.pem` beside `docker-compose.yml` and run `chmod go+r ca.pem`. Uncomment the mount to `/etc/cma-server/ca.pem` in `docker-compose.yml`, and add it to the `cma-server` service's own `volumes:` list too if there is one. Then set this in `.env`:

```
SSL_CERT_FILE=/etc/cma-server/ca.pem
```